The `/` character, typed in Claude Cowork, brings up the slash commands that the user's plugin installed. A plugin packages the skills, connectors, and slash commands for a role, and the guided setup started with `/setup-claude` installs one matched to the role the user picks. For more ideas organized by role, the user can browse Cowork use cases.